**Restoring a full week of Claude usage early**

A Claude user who has run through much of the weekly usage limit can have it refilled to full immediately, ahead of the normal weekly reset day, by redeeming a particular offer. That offer is the weekly reset, a type of limit reset. Limit resets go out only occasionally and only to eligible plans, and the effect depends on which type is displayed, so a full weekly refill comes from the one labeled as a weekly reset.